# Timeline: Actions and Projected Outcomes in `hiring_decision.md`

This timeline follows the closing parts of a sample output report from the Claude Agent SDK chief of staff agent example. The file sits at `claude_agent_sdk/chief_of_staff_agent/output_reports/hiring_decision.md` in anthropics/claude-cookbooks. Its subject, TechStart Inc, is fictional, so the numbers below are sample data about a plan to hire three senior engineers.

Once its decision framework is laid out, the report gives expected outcomes by quarter, then immediate action items, then key takeaways for leadership. Arranged here from the nearest horizon to the farthest, the actions and projections read as follows.

**"This Week"**: The CEO reviews and approves the recommendation, the CFO confirms Q2 revenue numbers and growth rate, and the CEO begins outreach to 5 target firms for Series B, a fundraising round.

**"Next Week"**: Senior engineer job descriptions are posted and 2 recruiting firms are engaged.

**"Within 30 Days"**: The company hires an Engineering Manager and closes the first senior engineer candidate.

**Q3 2024 (Jul-Sep)**: The report expects 2 of 3 engineers to be hired and ramping.

**Q4 2024 (Oct-Dec)**: It projects all 3 engineers fully productive and break-even in November 2024.

**Q1 2025 (Jan-Mar)**: It projects positive cash flow and a Series B close of $30M at a $120M valuation.

The takeaways for leadership come next, and one of them calls 15% month-over-month revenue growth the critical success factor. A footer ends the document and names three data files behind the analysis: `hiring_costs.csv`, `burn_rate.csv` and `revenue_forecast.json`. It sets the next review for after the July 2024 revenue close.